Noor runs a yoga studio, and her nephew is building a lobby screen that shows the week's Zoom calendar, repeating classes included, and when instructors are available. He needs a permission for looking things up.

Zoom's classic OAuth scopes `calendar:read` and `calendar:read:admin` are each associated with 12 APIs in the Zoom plugin's classic scopes reference (Anthropic's knowledge-work-plugins repository). For the screen, the relevant ones get and list events, list all instances of a recurring event, and query freebusy (free or busy time) information for a set of calendars. The others get a calendar, get or list calendars in the user's own calendarList, get and list ACL (access control list) rules, get and list the authenticated user's calendar settings, and get the color definitions for calendars and events.